An agent session in the Claude Agent SDK is run by a model that evaluates the prompt, requests tool calls and produces the final answer. A developer working in TypeScript or Python who wants to pick that model does so by setting the option named `model`. The choice can affect another setting: support for the `effort` parameter, which controls reasoning depth, varies from model to model.